Custom connectors in Claude, which are MCP servers added by entering a URL, have no in-product discovery: users can't browse or search for them, and Claude never suggests them. An enterprise customer browsing Claude will therefore find a vendor's directory listing but not the separate URL meant for elevated permissions or tenant-specific setup. Developers who pair an Anthropic Directory listing with an enterprise custom connector URL should describe each of the two connection paths in their own product documentation.